Years ago, a parking payment kiosk crashed across a whole city when a vendor's API began returning a status that the kiosk's Java `enum` had never heard of. The engineer who handled that outage is now adding a Claude-powered help screen and wants to know whether the same trap is waiting.

The Anthropic Java SDK is designed around that risk. Plain Java `enum` types are not trivially forward compatible, so using them could cause runtime exceptions once the Claude API starts responding with a new value. For that reason `Model`, `AnthropicBeta` and the SDK's other enum-like types are open classes. They still offer named constants, and each can also be constructed from an arbitrary string:

```java
Model known = Model.CLAUDE_OPUS_5;
Model newer = Model.of("some-new-model");
```

The engineer drops the defensive wrapper she had sketched for unknown values and uses the SDK types directly.